Only after a diner confirms a table should the restaurant's reservation assistant be able to take a pre-order. The design sketch hands Claude the ordering ability partway through the chat and withdraws the table lookup at the same moment. The target is Claude Mythos 5.2 on Amazon Bedrock.

That sketch depends on mid-conversation tool changes, meaning that the set of tools changes while a conversation is under way. Anthropic's docs list neither Claude Mythos 5.2 nor Claude Fable 5.2 on Bedrock for this feature, so code for those models on Bedrock should not depend on it. Bedrock serves both on `bedrock-runtime` only, and Bedrock's general feature list doesn't settle what they support.

A different approach avoids the dependency: define both tools from the start, and have the application's own code refuse a pre-order until a table is confirmed.